Nadia has just joined a skincare brand on Shopify as its only retention marketer. Nothing goes out automatically yet: new subscribers get no greeting, people who quit mid-purchase get no reminder, and buyers hear nothing afterward. She needs a plan for who receives what and when.

In the Claude marketplace, the plugin Shopify Sales & CRO Skills - Automations.app offers the shopify-email-automations skill. It plans four kinds of Shopify email flows, which are automated sequences of messages: welcome, cart or checkout recovery, post-purchase, and win-back for lapsed customers.

The plans are tailored to the merchant's storefront URL and consent rules, so they reflect the brand's own store. The skill is used for elements such as triggers that start a flow, eligibility for entering it, delays between messages, exits that remove someone, and the copy itself. Those elements answer Nadia's questions of who, what and when.